**Specification: an attribution coverage panel for Claude API traffic**

*Purpose.* The panel shows what share of requests reached Anthropic with a user profile ID, the `uprof_` value that attributes a request to one end customer.

*Data.* Query the usage endpoint of the Usage and Cost Analytics API (beta; available for this measurement on the Claude API and Claude Models on Google Cloud, Anthropic managed). Send `group_by[]=user_profile_id`, `limit=1000`, and no `time_bucket_width`, and read all pages. The row whose `user_profile_id` is `null` holds usage that named no profile.

*Requirements.*

1. Group by `product` in addition, and discard rows whose `product` is `null`. Without this step the `null` profile row also contains usage that is not a request, code execution container time being one example.
2. Keep the window short and recent, such as one day. Long ranges can time out, and they mix in traffic from the period before IDs were being sent.
3. Mark the latest 24 hours as provisional. Data normally lands within 4 hours, but it may need as long as 24.
4. When the `null` row is the only one returned, show "unverified" rather than 0%. The report might be omitting our profiles, so confirm another way: count IDs in our logs, test a path with a malformed ID, or ask the account team.

*Notes shown beside the panel.* Claude Managed Agents sessions disregard the user profile ID header, so their usage is attributed to no end customer, and serving end customers through them calls for a conversation with the account team. Claude Agent SDK and Claude Code traffic is attributed by adding `anthropic-user-profile-id` as a custom header, except on Amazon Bedrock, where the account team should be contacted instead.